**Five of our claude.ai projects all serve one client engagement. I'd like a single number for the lot so we can bill it back. Doable on Claude Enterprise?**

That is one of the jobs that project tags, a beta feature of Claude Enterprise, are meant for. A project tag pairs a category (the tag key) with a code (the value). Give all five projects the same value under the same tag key, and a report grouped by that tag key adds them into one total.

Charging Claude spend back works the same way whether your code is a cost center, a client-matter number, or some other code. Usage counts toward the value that a project had when the usage occurred, so set the tags before the work that you want to bill.